Monitoring PubMed and ClinicalTrials.gov for competitive readouts across a portfolio is the job of the Literature Surveillance agent that Anthropic's Claude Science product guide uses as an example. A life sciences platform or scientific computing team that has built such an agent on Claude Platform (Anthropic's API) can run it as a service that Anthropic hosts, with long-running sessions, scoped permissions and full execution tracing. The product that does this, for any agent built on the Platform, is Claude Managed Agents.